**The user-turn rule for thinking with prompt caching**

The user-turn rule on the Claude API determines whether the prompt cache survives a new user message when thinking (Claude's reasoning, returned in thinking blocks) is on. It looks at two things: content and model. A user message made up solely of tool results leaves the cache valid. Any other user content leaves it valid only on models that preserve earlier thinking blocks: Claude Opus 4.5 and later Opus models, Claude Sonnet 4.6 and later Sonnet models, Claude Haiku 5.5, and all Claude Fable and Claude Mythos models.